**I want to try `/research` in the claude-agent-sdk-demos research agent and look at the raw findings afterwards, before any polished report. Where are they supposed to go, and will I be able to trace where things came from?**

The command directs that findings be saved to `files/research_notes/`. That instruction is part of Output Requirements, the fourth step in `research-agent/.claude/commands/research.md` in Anthropic's repository. The same step asks for "clear, descriptive filenames" and tells Claude to include source URLs for citations, which gives you a way to trace findings back to their origin. The notes folder is separate from `files/reports/`, where the command's Synthesis step places the final synthesis once all research is complete.